# Decision guide: worktree, cloud session or cloud scheduled task in Claude Code

Three Claude Code features move work away from your main working directory. Two of them also go by older names.

**Several agents need to edit the same repository at once.** Choose worktree isolation. Claude then runs in a separate git worktree, which Claude Code keeps under `.claude/worktrees/`. Every parallel agent has its own copy of the files to edit, because changes remain on a separate branch in a separate directory. Enable it with the `-w` flag, or with `isolation: worktree` in a subagent's config.

**A task should run in the cloud instead of on your machine.** Choose a cloud session. `--cloud` sends a local task to run in the cloud, and `/teleport` pulls a cloud session into your local terminal. A cloud session begins from a fresh clone of your repository and doesn't read `~/.claude/` on your machine. Older material calls this a "web session", or uses "Claude Code on the web" for any cloud session. Today that second phrase refers only to the browser surface at claude.ai/code.

**Work should run in the cloud on a schedule.** Choose cloud scheduled tasks, formerly named routines. The command is `/schedule`, and `/routines` is an alias for it, so either one can be typed.

| Need | Current name | Older name |
| - | - | - |
| Separate file copies for parallel agents | Worktree isolation | |
| A session in the cloud | Cloud session | Web session |
| Scheduled cloud work | Cloud scheduled tasks | Routines |